**A failed click halts the later desktop actions in its turn**

Suppose one model turn asks for a `left_click`, then a `type`, and also calls a tool that has nothing to do with the desktop. If the click fails or is refused, the typing is not executed, while the unrelated tool runs anyway. This in-order, stop-at-first-failure handling of `computer_toolset_20260801` actions is the behavior of the Anthropic TypeScript SDK's beta tool runner, `beta.messages.toolRunner()`.